**Q: Can Claude's API just tell me why request 7 didn't reuse request 6's cached prefix?**

Yes, on platforms that offer cache diagnostics, and it should be your first tool. Include a `diagnostics` object on every request, chaining each one to the response before it. On the opening request:

```json
{ "diagnostics": { "previous_message_id": null } }
```

On every later request, set `previous_message_id` to the `id` of the previous response. For request 7, that's the `id` returned by request 6. The response then carries a `diagnostics` object of its own that names where the two requests diverged, which points you at the cache-breaker without any payload logging.

Availability is limited to some platforms. Where the feature is missing, capture the request payloads yourself and diff them.